Claude is described on Anthropic's healthcare solutions page as "built on HIPAA-ready infrastructure with safety guardrails designed for healthcare." The statement appears under the heading "AI you can trust." Anthropic pairs it with a claim about traceability: Claude's answers can be traced back to the material they came from, which lets a user verify an answer before acting on it. The exact term Anthropic uses for the infrastructure is "HIPAA-ready."